Two conditions decide whether a piece of Claude Code activity can be pulled from `/v1/organizations/usage_report/claude_code`: it must have happened on the Claude API, and its authentication must have gone through the company's Claude Console organization. Filtering the results by `customer_type` doesn't widen that boundary. Rows with `api` and rows with `subscription` alike represent Console-authenticated work. This endpoint is the Claude Code Analytics API, which delivers daily aggregated metrics and tracks no other kind of Claude Code deployment.